For a quarterly report, the operator of a podcast-production tool has to count how many long-term agent notebooks were opened between April and June, including those of shows that have since been retired. The current script fetches everything and compares dates by hand.

Those notebooks are memory stores in Claude Managed Agents (beta), meaning workspace-scoped memory that persists across sessions. The ListMemoryStores operation, `GET /v1/memory_stores`, can do the filtering itself. It accepts three filters:

- `created_at_gte` sets the earliest creation time.
- `created_at_lte` sets the latest creation time.
- `include_archived` controls whether archived stores, such as those of retired shows, are included.

The script sends the quarter's start as `created_at_gte` and its end as `created_at_lte`, together with `include_archived`. The request carries `anthropic-beta: agent-memory-2026-07-22`, which the SDK adds for `client.beta.memory_stores.*` calls.